Lindiwe tests software for a tutoring service that is about to release a custom classroom view for Zoom lessons. It runs well on the developers' workstations. In the code she sees layer-ordering numbers in the hundreds, and she wonders what belongs on her checklist.

Two recommendations from the Immersive Experiences guide in the Zoom plugin for Claude, part of Anthropic's `knowledge-work-plugins` repository, fit her review. Both appear among its performance considerations for the Zoom Layers API, which lets an app take over a meeting's video display.

The guide says to keep `zIndex` values, the numbers she noticed, in the 0-10 range. It also says to test on lower-end hardware, and gives the reason: "not everyone has a fast machine". Lindiwe asks the developers to bring the `zIndex` values into 0-10 and schedules a test of the layout on a slower laptop.